One long-lived worker at a website-maintenance shop runs Claude Code against repositories from many small businesses, signed in with the founder's claude.ai login. The shop wants each business's requests credited to that business.

User profiles fit this goal. Each is a record with a `uprof_` ID that represents one end customer. For Claude Code or the Claude Agent SDK, the ID goes in a custom header:

```text
anthropic-user-profile-id: uprof_011CZkZCu8hGbp5mYRQgUmz9
```

Two parts of the setup must change. A custom header applies to the whole process, so the shared worker has to become a separate process for each business. The claude.ai login must also give way to a credential from the organization that created the user profile. If the shop runs on Amazon Bedrock, it should contact its Anthropic account team instead of adding the header.